Mei has written "needs a backend and some storage" in her plan for a recipe-sharing site and doubts that a coding agent can build cloud resources from so little. The `cdk_stack` part of `BUILD_PLAN_TEMPLATE.md`, in the archived repository anthropics/riv2025-long-horizon-coding-agent-demo, lists what to define instead: API Gateway (HTTP API or REST API), Lambda functions with their handlers and routes, database tables (DynamoDB tables, GSIs, or RDS instances), S3 buckets if needed beyond the preview bucket, IAM roles and policies, and any other AWS resources.

The detail matters because, as the template states, the demo's agent will write this description as a CDK file:

```
infrastructure/lib/{project}-stack.ts
```

The instruction is to "include enough detail for the agent to implement the full stack," so Mei's plan should name each handler, its route and each table.